**Q: New Code sessions in Claude Desktop connect to Remote Control without my asking. What decides that: the app's setting or my settings file?**

New local or SSH sessions connect, and so appear on your other devices, based on the **Use Remote Control from your phone and other devices** dropdown in **Settings > Code** or **Settings > Claude Code**. The exception is when `remoteControlAtStartup` is `false` in managed settings, which stops them from connecting automatically.

Until you save a dropdown choice, Desktop uses `remoteControlAtStartup` from your user or managed settings. With no saved choice, this entry in `~/.claude/settings.json` keeps new sessions from connecting, unless managed settings set the key to `true`. It also stops terminal sessions from connecting automatically:

```json
{
  "remoteControlAtStartup": false
}
```